**Q: Our identity provider can't do dynamic client registration, but we really want staff to use their normal login for our MCP connector in the Claude Office add-ins. Are we stuck?**

No. Run your own authorization server that meets the add-in's OAuth sign-in requirements, on the MCP server's origin or a separate one. If the MCP server publishes protected-resource metadata, that metadata must name your authorization server.

On a third-party platform deployment, sign-in then goes like this: the add-in opens your authorization endpoint in the user's browser, and that endpoint can redirect to your identity provider. Afterward your authorization server sends the browser to `https://pivot.claude.ai/auth/gateway-callback` and issues the tokens. This is also the route for signing users in through Microsoft Entra ID.